**A role grants the feature but nobody can use it**

An admin on a Claude Enterprise plan might enable an artifact feature in a custom role for a small team and find that the team still has no access. Custom roles are per-user switches that sit under a main one and can't override it. The fix is to turn on the organization setting for that feature first, then use roles to narrow who has it.